# The advisor tool: what three benchmarks show

An advisor is a stronger Claude model that a working model, the executor, can consult during a task. Developers enable it by adding the advisor tool, which is in beta, to a request. Claude Managed Agents users give the session an advisor, and Claude Code also supports escalating hard decisions with the tool.

Anthropic compared pairings with their executors running alone at the same effort, and the outcome followed how often advice was requested.

Only one pairing consulted often. On an internal agentic-coding benchmark, Claude Opus 5.5 at `high` asked Claude Fable 5.1 about 1.4 times per attempt and reached 90.1%. That 1.7-point lift was at the edge of run-to-run noise and cost $2.92 USD per attempt, about 2.1 times the solo price. Raising effort on Opus 5.5 buys about the same improvement.

The other pairings barely used their advisors. On GPQA Diamond, neither Claude Haiku 5.5 nor Claude Sonnet 5.5 consulted Claude Opus 5.5 on any of the 198 questions, with no system prompt asking them to. They paid 12% and 25% more per question for scores within noise. On Chartography, Opus 5.5 at `low` consulted Fable 5.1 once in 300 tasks and scored 61.7, which was 7 points under the executor alone.

Two practices follow. Measure the consult rate on your own tasks, because unconsulted advice has no value. Recheck the pairing whenever a model is released, because an advisor supplies only what the executor cannot already do, and releases change that capability gap along with the price ratio.